Does the server need to answer allow before enforcement comes back? It does not: any valid verdict to Anthropic's automatic test prompt is sufficient, a deny included. Only a webhook failure, such as a timeout or a non-200 status, keeps things suspended, and in that case further checks follow. The checks stop if an Owner changes the configuration, though an Owner may re-enable **Enforce verdicts** at any time. These rules govern the tripped circuit breaker of Inference hooks, a Claude Enterprise-only feature that calls your AI security server.